To lower what each task costs on the Claude API through a budget, the model has to know the limit so that it can pace its work. A control built this way guides spending without enforcing a cutoff, so a developer needs to measure whether tasks on their workload really stay within it. The feature is the task budget, a beta capability that requires streaming and that only some current Claude models support. It differs from hard stops such as a Managed Agents session budget, which caps damage without making tasks cheaper.